Organic CTR (click-through rate) is one of nine SEO metrics in the performance-report skill of Anthropic's knowledge-work-plugins marketing plugin. It is clicks / impressions in search results and shows title and meta description effectiveness. Pages indexed shows crawlability and site health. The other seven are organic sessions, keyword rankings, domain authority (a third-party authority score), backlinks, page load speed (time to interactive), organic conversion rate (organic conversions / organic sessions) and top entry pages.